Last spring a consultancy had no single sign-on, so its admin let Claude sign staff in to Notion directly. The company has now adopted Okta, and she wonders whether Notion can run on both arrangements or whether the first choice is permanent.

Her setup is Enterprise-managed auth, which authorizes connectors centrally on Claude's Team and Enterprise plans. It has two identity sources: IdP-managed (generally available), where the identity provider signs the user in, and Claude-issued (beta), where Claude does. Each connector uses one identity source at a time, so Notion cannot use both together.

The choice isn't permanent. An admin can switch later on the same setup screen, found under Organization settings > Connectors, in the Managed authorization setup on the connector's Configuration tab. Moving to IdP-managed auth requires SSO with a supported identity provider, enabled on both Claude and the connector. Okta is supported.